When Claude is briefly unreachable, a hotel front-desk assistant lets another company's model answer one guest message, including a call to its room-lookup tool. Afterward the developer wonders how to store that reply, and whether Claude's earlier reasoning must be wiped.

Nothing needs wiping. Append the other provider's turn at the end of the history, written as `text` and `tool_use` content. Claude's earlier thinking stays valid.

The reason lies in preserved thinking. On models that have it, such as Claude Opus 5.5 or Claude Haiku 5.5, a thinking block is tied to what came before it: `system`, `tools`, and every earlier message. A turn added at the end changes none of that. The assistant keeps sending the whole conversation and leaves earlier messages, the system prompt, and the tools untouched, since editing them can fail the prefix check and cause a 400 error.